A systems administrator at a manufacturer keeps a spreadsheet of what each Slack app is permitted to do. A colleague forwarded him a months-old screenshot of Claude's permissions, and he is about to copy it in.

He should read the list from Slack's install consent screen instead. That screen shows the full current set of scopes for the Claude app used with Claude Tag, and it is the canonical reference, since the set can change between releases.

In broad terms, the app requests bot scopes (permissions granted to the app itself) for reading and posting in channels it's a member of, reactions, files, canvases, user lookup and public-channel search. Two that Slack admins commonly ask about are `channels:join` and `users:read.email`. His spreadsheet entry should reflect what the consent screen shows on the day he approves.